An MCP server that disconnects leaves behind tool definitions nobody can serve. Claude API models with preserved thinking (Claude Mythos 5.1, Sonnet 5.5+ and others) verify earlier reasoning against the `tools` that were sent, so those definitions remain in the array. Any call that still reaches the dead tool gets a normal "not available" error from the application. To tell the model the tool is withdrawn, append a `role: "system"` message containing a `tool_removal` block, which needs beta `mid-conversation-tool-changes-2026-07-01`.